**From a HubSpot token to a saved connector**

With a HubSpot private app token in hand, an admin still has to register it with Claude Tag. That happens in a connect form, which opens after clicking **Add** and choosing **HubSpot**, and the **Connect** button saves the result. Saving a service's first credential there makes it active across all workspaces and channels immediately. The place to start is Organization settings, then Claude Tag, then the tab named Claude's connectors.